**Q: Latency and horizontal scaling needs raised in the MCP Enterprise IG: where do they end up?**

They go to the Transports Working Group (WG). The Model Context Protocol (MCP) Enterprise Interest Group (IG) collects the transport-level needs that enterprises have, meaning non-functional requirements such as latency and horizontal scaling, bundles them, and provides the bundle as input to the Transports WG. The Enterprise IG doesn't write or own specification proposals itself. Its part is to supply the requirements, while concrete specification changes are driven through the appropriate Working Groups.